Two Claude API requests that say nothing about thinking can behave differently if they target different models. Sent to Claude Mythos Preview or to a Claude 5 or later model, such a request runs with thinking enabled. Sent to any other model, it runs with thinking disabled. The omitted field is `thinking`, written `Thinking` in C# and Go. Developers who want thinking disabled should check their specific model, because the ability to switch it off, and the effort levels where that works, differ by model.